The code `organization_compliance_restricted` tells a Claude Compliance API client not to retry a delete. It is found in `error.details.error_code` of a 403 `permission_error` when deleting a project in the new projects experience or one of its files. One of the organizations the key reaches has compliance settings that do not allow that kind of project to be deleted through the Compliance API. If the content must be deleted, contact your Anthropic representative. The same response can also follow an earlier call that already deleted the project.